**`items.slack.workspace_id` in the Claude Tag Slack workspaces data source**

`items.slack` is a read-only attribute on every item returned by `anthropic_beta_claude_tag_slack_workspaces`, a data source of the Anthropic Terraform provider (public beta). It holds one String, `workspace_id`, which is Slack's own identifier for the workspace. The value starts with `T`, in the format `T0123ABCD`. The data source's optional `slack_workspace_id` argument takes this same Slack identifier, not the item's `id`.

```hcl
data "anthropic_beta_claude_tag_slack_workspaces" "all" {}

output "slack_ids" {
  value = data.anthropic_beta_claude_tag_slack_workspaces.all.items[*].slack.workspace_id
}
```